"Building on the Claude Platform: Claude Fable 5 and model orchestration patterns," a webinar from Anthropic, teaches developers to build an eval suite, meaning a set of evaluations for testing models. The suite is drawn from and scoped to the developer's own tasks, and it is meant to survive model upgrades. The session also shows how to use it to decide which work moves to Claude Fable 5.